**Code review: a one-shot counting request to the Claude API (Python)**

The submitted change adds a one-shot example to an image prompt. One-shot prompting here means that the message includes an image with a known count, states the correct answer, and then asks about the target image.

```python
import base64

def encode(path):
    with open(path, "rb") as f:
        return base64.standard_b64encode(f.read()).decode("utf-8")

content = [
    {"type": "image", "source": {"type": "base64", "media_type": "image/png", "data": encode("example.png")}},
    {"type": "text", "text": "This image contains 12 marbles."},
    {"type": "image", "source": {"type": "base64", "media_type": "image/png", "data": encode("target.png")}},
    {"type": "text", "text": "How many marbles are in this image?"},
]
```

**Encoding: approved.** The function reads in binary mode, applies `base64.standard_b64encode`, and calls `.decode("utf-8")` so that `data` receives a string.

**Block shape: approved.** Each image block has `"type": "image"` and a `source` containing `type`, `media_type` and `data`. The blocks sit alongside text blocks, and the whole list belongs in a user message.

**Prompt design: approved.** The example image and its stated answer give Claude a reference point for the type of analysis wanted.

**Dimensions: change requested.** Before this change, the request carried a single image, for which the Claude API allows up to 8000px in height and width. It now carries two, so the maximum for multiple images applies: 2000px. Please confirm that both `example.png` and `target.png` fit within that.

**Size check: change requested.** Each image can be at most 10MB, measured after base64 encoding. Any validation should therefore look at the string that `encode` returns, not at the file on disk.